**Q: "May or may not have been stored"? Do I need to go check the Bundle by hand before trying my credential again?**

You can simply resend the same request. The full message from the Claude Tag API says so:

```text
the credential may or may not have been stored; send the request again, which adds no duplicate
```

Its code is `create_outcome_unknown`, with status `503`, and it means the API couldn't confirm that it added the credential to the Bundle. The retry won't create a second credential. If the retry returns `credential_already_exists` (status `409`), the credential in `error.details.credential_id` is usually the one that your first request added, and nothing more is needed. The Claude Tag API is a beta for Claude Enterprise organizations only.